# Troubleshooting: an MCP event subscription was refused or terminated

**Applies to:** clients of servers that implement the Model Context Protocol Events extension as described in SEP-3415 (created 2026-10-05).

**Symptom: the subscription is rejected at the start.** An authenticated server is required to verify, at subscribe time, that the principal has permission for the requested event type with the arguments supplied. A Slack server, for instance, checks the user's access to the channel named in the arguments. Confirm that the user can reach the specific object being watched. A failed permission check is reported as `Forbidden`.

**Symptom: events flowed for a while, then the server ended the subscription.** Passing the first check is not permanent. Servers SHOULD re-verify permissions periodically at delivery time. If the user has lost access, such as by being removed from a Slack channel, the server terminates the subscription with the signal for that delivery mode.

**What to do next.** SEP-3415 requests five general-purpose error codes, and they also travel inside `terminated` signals, the messages that tell a client its subscription has ended. Read the code and branch on it:

| Code | Client response |
| - | - |
| `NotFound` | Rediscover event types and resubscribe |
| `Unsupported` | Rediscover event types and resubscribe |
| `Forbidden` | Stop |

Servers list their event types with `events/list`.

**Caveat.** The SEP left open whether these codes should be new allocations or `InvalidParams` with typed `data`. The need to branch on them inside `terminated` signals was its argument for keeping them distinct. The current MCP specification holds the authoritative requirements.